Customer work can be automated by agents that watch for signals and then carry out the work on their own. A Claude Marketplace listing offers this to Claude users, who both build the agents and set their schedules. The agents are called Cora agents, and they belong to the Cora plugin, which also lets users query their customer data and prepare for meetings in Claude.